The Low Latency Voice Assistant Notebook, part of the ElevenLabs <> Claude cookbook in Anthropic's claude-cookbooks repository, covers the tradeoffs between different streaming approaches for a voice assistant that pairs ElevenLabs speech with Claude's responses. It also explains the cookbook's conclusion, which is that WebSocket streaming provides the best balance of latency and quality.